**Q: One of my MCP tools has two parameters I want exposed as headers. Could I label one `Region` and the other `region`? They're different strings, after all.**

You can't. The label you mean is `x-mcp-header`, the annotation that makes a client copy a tool parameter into an `Mcp-Param-{name}` HTTP header. Under the Model Context Protocol proposal SEP-2243 (created 2026-02-04, status Final), each value MUST be case-insensitively unique among all `x-mcp-header` values in the tool's `inputSchema`. `Region` and `region` count as duplicates, and HTTP header names are themselves case-insensitive.

A client on the Streamable HTTP transport MUST reject a tool definition with such a clash, so give the two parameters names that differ by more than letter case. Check the current MCP specification too, since SEP-2243 is kept as a historical record.